Claude Tag can work through a filing list, meaning a list your team keeps of filings that need checking. For each item it finds the matching filing, tests it against the list's criteria, and reports in the Slack thread. Point it at the list and at the place the filings live:

```text
@Claude work through this week's filing list in the shared folder. For each item, find the matching filing, check it against the list's criteria, and post its status and what's missing.
```

Naming the list and the folder together scopes the search to the documents that matter.